Every associate on a private equity deal team uses Claude, but each one asks it for one thing at a time, in their own way, linked to their own tools. The senior principal who leads the team wonders where that leaves them and what she personally should do about it.

On the AI maturity curve in Anthropic's guide "The AI Investment Firm", this is the first of four levels, called "Individual tasks". People prompt Claude on single tasks, with connectors to their own tools. The guide assigns the step up to senior people like her: they write the team's methods down as skills. A skill here is a method of the team captured in writing so that others can run it. Once that expertise exists as skills and plugins that everyone runs, the team has reached the second level, "Team workflows".